A reviewer on a fleet telemetry project worries about the Claude access rule for its Azure analysis service. The rule matches the start of the token's subject, and she asks whether some longer subject could slip through.

The field is `subject_prefix` on an Anthropic federation rule, the Workload Identity Federation object that decides which tokens may be exchanged for an access token. It can be used in addition to the `claims` map or instead of it.

For the Microsoft Entra identities used by Azure workloads here, `sub` values are fixed-length canonical GUIDs. A `subject_prefix` holding the full 36-character object ID therefore matches only that one subject. This guarantee comes from Entra's subject format, not from `subject_prefix` in general. A wildcard or partial GUID matches more identities than intended and should never be used.